**Which Claude sign-in claim answers which question**

Reading an ID token from a sign-in with Claude (beta), a developer who wants to know when the person last authenticated to Claude looks at `auth_time`. To tell one ID token from another, the unique ID is in `jti`. The earliest time of validity comes from `nbf`. The value that the app put in its authorization request comes back as `nonce`, a claim that is missing when the app sent none. Refreshed ID tokens omit `auth_time` and `nonce`.